Suppose a client for the Claude Compliance API fills its version header from a variable that was never set, so the header goes out blank. Or suppose a typo turns `2026-10-21` into a string that matches no available version. Either mistake fails on all Compliance API endpoints alike, whether the call targets the Activity Feed or any other path. The response is a 400 `invalid_request_error`, and the header to correct is `anthropic-version`.